Claude Code server-managed settings, the central configuration that Anthropic's servers deliver to an organization's clients, have three requirements. The organization needs a Claude for Teams or Claude for Enterprise plan. The person who views or edits the configuration needs the Owner or Primary Owner role in the Claude organization. Network access to `api.anthropic.com` is also necessary.